**Keeping a managed agent's inference in the US region**

Where inference runs for Claude Managed Agents involves three levels, according to a July 2026 Claude Cookbook recipe on data residency by CJ Avilla. The workspace has a policy called `allowed_inference_geos`. One session can use a different geography than its agent through `agent_with_overrides`. The agent itself carries a pin, which can be confirmed on a session, and the field that pins it to US-region inference is `model.inference_geo`.